An invoicing tool for freelancers has a Claude assistant, and its developer wants to tell Anthropic a little about each account: where the freelancer is based, when they joined, and which plan they pay for. He is unsure where each value belongs.

These details go in a user profile, Claude Platform's means of attributing requests to one end customer. In the `POST /v1/user_profiles` body, customer details such as `country` and `onboarded_at` sit inside `external_user_details`. The `metadata` object is separate and top-level, and it can carry the plan:

```json
{
  "external_user_details": {
    "entity_type": "individual",
    "country": "ES",
    "reference_id": "user-4821",
    "onboarded_at": "2026-03-15T10:00:00Z",
    "account_status": "active",
    "email_hash": "8fac453d04351152e705c17d1ce2a0f079400e2a0edf662e97d803427fd608c9"
  },
  "metadata": {
    "plan": "pro"
  }
}
```

Any of these fields may be left out, and Anthropic doesn't verify the values. The call returns the profile with its `uprof_` ID, which he sends on that freelancer's Claude API requests.